# Treating a cached Claude conversation as append-only

Prompt caching on the Claude Messages API stores a prefix of a request so that later requests can resume from it. The prefix is built in the order `tools`, then `system`, then `messages`, and a change at one level invalidates that level and every level after it. Rewording a tool description on turn forty therefore discards the cached tools, system prompt and message history together.

The alternative is to grow the conversation only at its end. The `tools` array and the top-level system prompt stay exactly as the first request sent them, so the cached prefix keeps matching. Any change arrives as a mid-conversation system message, which is an entry with `{"role": "system"}` appended to `messages`. Only some models support these messages.

Such a message can carry two kinds of change. A new instruction, such as a request to answer in shorter paragraphs from now on, is sent as the text of the message. A new tool, or a revised definition of an existing tool, is sent inside a `tool_addition` block. The tool route is in beta: it needs the `inline-tools-2026-09-15` beta header and a platform that accepts that header, and in some cases it still produces a cache miss.

Claude Sonnet 5 does not offer mid-conversation system messages. An application on Claude Sonnet 5, or on any other model without support, has two choices. It can migrate to a model that supports the messages, or it can edit the system prompt or tools in place. An edited system prompt invalidates the system and message caches, and edited tool definitions invalidate the entire cache.